Two separate decisions shape a self-hosted worker deployment for Claude Managed Agents, which is in beta. You decide whether work is claimed by a continuous poller or by a handler that a webhook wakes; these options are called always-on and webhook-triggered. You also decide whether sessions execute inside the claiming worker or in a fresh sandbox each; these are called in process and sandbox per session. Continuous polling with all sessions in one process, on one `ant` CLI worker, is the combination used by the self-hosted sandboxes quickstart.